**Q: I've tried every fix in Anthropic's monitoring troubleshooting doc. I seem to remember Claude Code has built-in commands for diagnostics and bug reports. Is that correct?**

Correct. When its solutions don't resolve an issue, the troubleshooting guide in anthropics/claude-code-monitoring-guide says to run diagnostics with the first command below and report bugs with the second:

```bash
claude /doctor
claude /bug
```

It also points to the official [Claude Code Troubleshooting](https://docs.anthropic.com/en/docs/claude-code/troubleshooting) documentation and the [Claude Code GitHub Issues](https://github.com/anthropics/claude-code/issues). For telemetry-specific issues, it adds three more checks: review your OTEL (OpenTelemetry) collector logs, check Prometheus targets at http://localhost:9090/targets, and verify your organization's firewall rules.